**An extra hop when stored data is read or written**

A timing trace for a recipe-planning assistant shows that saving and reopening stored content takes slightly longer than last month. The one change since then: the team began protecting its Claude Platform workspace with an encryption key from its own cloud account.

That setup is customer-managed encryption keys (CMEK), and a small delay fits how it operates. Anthropic's data keys encrypt the stored data, and the team's key wraps (encrypts) those data keys. To write or read data, Anthropic calls the team's key management service (KMS) and asks it to wrap or unwrap a data key. Each wrap or unwrap is a round trip to the KMS, which can add a little latency. Key location is worth checking: on Claude Platform, Anthropic processes encryption operations in US regions, so a key outside the US costs some latency.